**We run the sandbox on our own server, but all our skill folders and datasets sit in S3 buckets. Can a Bedrock session point at those buckets directly?**

Not with a self-hosted sandbox. In Claude Managed Agents on Amazon Bedrock (beta), keeping skills in Amazon S3, or naming S3 files and folders in a new session, works only with Amazon Bedrock AgentCore Runtime, the service that runs the built-in tools in your AWS account.

You have two options. Put the skill folders and the data in your sandbox, and name the files and folders there when you start a session. Or run the session on AgentCore Runtime by setting `environment_id` to its ARN, which makes S3 usable.

Either way you supply every skill yourself, because Amazon Bedrock has no prebuilt skills and no Skills API.